Anthropic's Brex case study gives two sets of automation figures. Its headline numbers are 75% of expense transactions automated and 169,000 hours saved per month on expenses and accounting. The study also states that Brex automates 60% of expenses, saving customers about 73,600 hours monthly with auto-generated receipts and expense documentation. Brex uses Claude in Amazon Bedrock.